A colleague told Henrik about handing Claude a list of tasks and having them run side by side. Henrik, who pays for Max, opened claude.ai/code/projects/browse in his browser and got "Page not found".

The feature is Claude Code Projects, currently in public beta, where one conversation coordinates parallel worker sessions called threads. Creating a project requires a Pro, Max, Ultra, or Team plan, or an Enterprise seat other than **Lite**. Henrik's plan qualifies.

On Pro, Max, and Ultra, the check is to open that address and look for a **New project** or **New** button. "Page not found" means Anthropic might not have turned Projects on for the account. Team and Enterprise work differently: there, Projects must be turned on for the organization.